**Q: Filling in our model inventory sheet. For Claude Mythos Preview I've got blank cells under alias, status and end date. What goes in them?**

Under alias, write "none". Claude Mythos Preview has only its full ID, `claude-mythos-preview`. The status is Deprecated, which puts it among the models retiring soon, and the retirement date is TBA (to be announced).

Add a note on scope. That status and date apply to the Claude API, Claude Platform on AWS, Claude Models on Google Cloud (Anthropic managed) and Microsoft Foundry, whereas Amazon Bedrock and Google-managed Google Cloud set their own schedules. If your sheet has a replacement column, the successor is `claude-mythos-5-2`, which is for verified organizations only. Other organizations should use `claude-fable-5-2`.